# Questions and answers: the Zoom plugin's macOS architecture for the Video SDK

**Where does this architecture come from?**
It is the "macOS Architecture Concept" page in the Video SDK skill of the Zoom plugin. That plugin is partner-built, is published in Anthropic's knowledge-work-plugins repository on GitHub, and helps with planning, building, and debugging Zoom integrations.

**What do the views communicate with?**
AppKit/SwiftUI views communicate with a Session Coordinator, the central component of the design.

**Which component contacts the Token API?**
The Session Coordinator does. It has two call targets, the Token API and the Zoom Video SDK for macOS.

**Where do SDK events go?**
The SDK produces a delegate/event stream, and the Session Coordinator is its destination.

**What drives the render state?**
View/window render state is driven by the coordinator, the same component that receives the SDK's events.

**Should render state and session state be kept together?**
No. The Zoom plugin's design guidance for these macOS apps calls for render state to stay apart from transport/session state.

**Which actions get special treatment?**
Three of them do. The plugin's wording is, "Treat join, share, and leave as explicit transitions."

**How many connections does the architecture contain?**
There are six: views to coordinator, coordinator to SDK, coordinator to Token API, SDK to event stream, event stream to coordinator, and coordinator to render state.